**Q: Claude Code just blocked a write to a file on our team's `\\server\share` drive. If I put the session in its own worktree, will that get around it?**

No. Claude Code's worktree-isolation guard, which checks that writes and command working directories don't reach the shared (main) checkout, blocks network-shaped paths while the session's checkout is on a local disk. Network-shaped means a path naming a drive that isn't on your machine, a UNC share such as `\\server\share\file`, or a `/net` automount path. The guard can't verify that such a path stays out of the shared checkout, so it refuses the write or command. Isolating the session in a worktree doesn't lift the block. If the file really is inside the worktree, Claude can address it by its local, plainly spelled path.